# How the `tools` list is organized in `anthropic_beta_bedrock_agent`

The Anthropic Terraform provider (`anthropics/anthropic`, in public beta) has a resource named `anthropic_beta_bedrock_agent`, which describes a Managed Agents agent on Amazon Bedrock. The agent's tools are declared in its `tools` list, and the schema for that list nests several levels deep.

At the top level, an entry of `tools` has four attribute blocks, all optional: `agent_toolset_20260401`, `custom`, `mcp_toolset` and `memory_toolset_20261030`. The resource's example configuration uses the first with nothing inside it:

```terraform
tools = [{ agent_toolset_20260401 = {} }]
```

One level down, `agent_toolset_20260401` accepts two attributes, and neither is required. `default_config` holds the default configuration that applies to every tool in the set. `configs` is a list of overrides, each aimed at an individual tool.

An entry of `configs` names its tool through an optional block. Eight such blocks exist: `bash`, `edit`, `glob`, `grep`, `read`, `web_fetch`, `web_search` and `write`.

The `bash`, `edit` and `glob` blocks show how an override relates to the default. Each of them has an optional Boolean called `enabled`, which determines whether that tool is enabled and available to Claude. A value given there overrides the setting in `default_config`. The following toolset turns `bash` off whatever the default says:

```terraform
tools = [{
  agent_toolset_20260401 = {
    configs = [{ bash = { enabled = false } }]
  }
}]
```

Because the provider is beta pre-release software, Anthropic warns that breaking changes may require updates to a configuration.